Subtitling a feature film takes a translation bureau's engine a long time, so the developer wants the agent to chat with the client and fetch glossaries in the meantime. She asks whether this changes anything for security.

It does. Async tools on the Claude Messages API fit the job: the application answers the slow call with a `tool_result` whose `status` is `"running"` and sends a second `tool_result` for the same call when the subtitles are ready. The real result can therefore appear much later in the conversation than its call, which raises the chance that someone can make fake text look like that result. Prompt injection, meaning planted text that tries to redirect Claude, is possible with any tool, slow or fast. The bureau should enforce approvals for risky steps, such as payments, in its own code.